**Q: I'm in-house and new to the claude-for-legal repo. We need to tell a vendor they've breached and have to fix it. Is there a skill meant for getting ready for that kind of letter, and what do I type after the command?**

Yes, the demand-intake skill in Anthropic's litigation-legal plugin covers that case. It is intended for prepping a demand letter, running intake before drafting, or capturing context for five named kinds of demand: a payment demand, a breach/cure notice, a cease-and-desist, an employment separation or a preservation demand. Your vendor letter is a breach/cure notice. The command is `/demand-intake`, and its argument hint is:

```
[title] [--full]
```

The first argument is a title for the demand, and `--full` is the flag that runs the complete intake.